An endpoint security lead wants visibility into the commands Claude runs on staff Macs and Windows PCs. His tool on each device cannot see them, because Claude Desktop on Claude for Government runs Chat and Cowork code inside a local virtual machine that device-level endpoint software doesn't see into.

A beta option addresses this. On Claude Desktop 6.6395.1 or later for macOS and Windows, an agency can run an approved vendor's endpoint detection and response (EDR) sensor inside the sandbox virtual machine.

Two consequences belong in his decision. The sensor can send prompts, files and Claude's responses to the EDR vendor. Also, the **Allowed network hosts** setting doesn't limit the sensor's traffic, so he cannot rely on that host list to restrict it. Before proceeding, he checks that his vendor is an approved one and that the fleet runs version 6.6395.1 or later.